# Decision guide: what the trade-study memo says for each sensitivity result

In the Claude for Manufacturing plugin, the trade-study-report skill has Claude vary a trade study's criterion weights over a plausible range, meaning the weights a reasonable reviewer would consider, and recompute the ranking at each weighting. What goes into the memo depends on the outcome.

**If the same option wins at every weighting:** state plainly that the recommendation is strong and defensible. A result of "stable across the whole plausible range, no flip found" does not mean that the step was wasted. The skill gives it the same weight in the memo as a finding that the decision is fragile. Its phrase is "The absence of sensitivity is itself the finding," and that finding allows a reviewer to sign off without re-running the numbers.

**If an option loses at every plausible weighting:** report it. The skill does not count such an option as a close alternative, since it is not actually in contention. The memo may recommend removing it from further consideration. Carrying it forward as a hedge is the course the skill steers away from.

**If two weighted totals are closer than the scores' precision supports:** say so explicitly and do not name a false winner. The skill's sample wording covers Options B and C, separated by 0.1 where individual scores are confident only to about 0.3, and calls that "not a distinguishable result." The recommendation in that sample rests on a stated reason beyond the score, not on the marginally higher total.